Diligence, one of the four competencies of the 4D Framework for AI Fluency, means owning the final result fully, regardless of AI's role. Claude Academy's AI Fluency for Builders course connects it to builders' questions about responsibility, testing, and accountability for what they ship. Along with Delegation, Diligence makes up the framework's outer loop, which guides bigger decisions about when and how to use AI.